Claude for Word, Anthropic's add-in for Microsoft Word on Pro, Max, Team, and Enterprise plans, can work through comment threads, editing the anchored text and replying with what it changed. In a contract, an example prompt is "Work through all five reviewer comments as tracked changes." In a finance memo, it is "Address the partner's comment on the Risks section." Always review the tracked changes before accepting them.